Restarting the dispatcher in a Kubernetes database restore of self-hosted Claude Managed Agents comes with permanent data loss: sessions created since the backup lose their `/workspace` files, whether or not idle cleanup is on. Any workers that you stopped should be started beforehand. The restart results from deploying the sandbox chart out of the old archive's top directory, once for each environment and with that environment's own release name, namespace and sandbox values file:

```bash
helm upgrade cma kubernetes/chart --namespace cma -f cma-values.yaml --wait
```